**The page shows another workspace's ID**

*I opened the Data retention page in the Claude Console to grab a compartment ID for our AWS KMS key policy, but I think it's showing our staging workspace. How do I see the one I actually want?*

Use the dropdown menu at the top of the page, which selects the workspace shown. Go to https://platform.claude.com/data-controls/retention, pick the workspace you want from that dropdown, and look under **Encryption key**. The value labeled **Compartment ID** is the one to copy.

That ID identifies the workspace in an AWS KMS key policy that limits a customer-managed encryption key (CMEK) to named workspaces. If several workspaces use the key, change the dropdown selection and copy each one's ID in turn, since an unlisted workspace can't use the key.